# Ramp in the Claude Marketplace

Ramp has a listing in the Claude marketplace at claude.com/marketplace/plugins/ramp. Its one-line summary reads "Analyze spend and handle expenses, bills and approvals in Ramp," and a button labeled "Add to Claude" is how a person adds it.

The longer description separates two kinds of people. A user connects a Ramp account and can then, in the listing's words, "analyze spend and handle receipts, expenses, bills and more." Admins get a wider reach: the listing says they "can also manage approvals, cards and accounting across the company." The word "also" marks the admin abilities as additions to the general ones, and the phrase "across the company" is attached to those admin abilities.

Under the heading "Tools," the Ramp listing names 17 entries, in this order:

1. `execute_query`
2. `clear_table`
3. `load_spend_export`
4. `load_spend_exports`
5. `load_purchase_orders`
6. `load_cards`
7. `load_limits`
8. `load_entities`
9. `load_departments`
10. `load_users`
11. `load_memos`
12. `load_locations`
13. `load_spend_programs`
14. `load_vendors`
15. `get_ramp_categories`
16. `submit_feedback`
17. `get_current_user`

Two of these names differ by a single letter. `load_spend_export` is singular and `load_spend_exports` is plural, and the listing shows them as separate tools, third and fourth in the sequence.